Clicking through settings screens doesn't suit the developer behind an invoice-scanning product, who keeps every setup action in a Python repository. She wants one call that tells Anthropic which Amazon S3 bucket her company plans to use.

For customer-owned storage in Enterprise Frontier Safeguards (EFS, in beta), the Anthropic Python SDK offers `client.beta.organization.external_storage.create(...)`. Its two arguments here are `display_name` and `provider_config`, which identifies the bucket.

```python
import anthropic

client = anthropic.Anthropic()

storage = client.beta.organization.external_storage.create(
    display_name="Invoice app retention",
    provider_config={
        "type": "aws",
        "account_id": "111122223333",
        "bucket_name": "invoice-app-claude-retention",
        "region": "us-east-1",
    },
)

print(storage.id)
print(storage.status.type)
```

The returned object is an External Storage, Anthropic's record of the bucket, and its `id` and `status.type` are readable straight away. She runs the script with an `org:admin` access token in `ANTHROPIC_AUTH_TOKEN` and with `ANTHROPIC_API_KEY` unset. The setup file still comes from the Claude Console.